**How are branches and commits supposed to be organized when I contribute to claude-cookbooks?**

Work on a feature branch named after you and the change, in the form `<your-name>/<feature-description>`:

```bash
git checkout -b alice/add-rag-example
```

Keep your commits atomic, which in the Claude Cookbooks Git workflow means one logical change per commit. Write clear, descriptive messages and reference issues when applicable. Once the work is ready, push the branch and open a pull request:

```bash
git push -u origin your-branch-name
gh pr create
```

If you'd rather not use `gh pr create`, the anthropics/claude-cookbooks guide also lets you open the PR through the GitHub web interface.